`WorkloadIdentityCredentials`, imported from `anthropic` in the Python SDK, connects an Idira Secure Workload Access (SWA) token provider to the Claude API client for Workload Identity Federation. Its `identity_token_provider` argument takes the function that fetches the JWT-SVID identity token, and four ID arguments are filled from environment variables. The object goes in the client's `credentials` parameter.

```python
import os
import anthropic
from anthropic import WorkloadIdentityCredentials
from spiffe import JwtSource

jwt_source = JwtSource()

def fetch_jwt_svid() -> str:
    return jwt_source.fetch_svid(audience={"https://api.anthropic.com"}).token

client = anthropic.Anthropic(
    credentials=WorkloadIdentityCredentials(
        identity_token_provider=fetch_jwt_svid,
        federation_rule_id=os.environ["ANTHROPIC_FEDERATION_RULE_ID"],
        organization_id=os.environ["ANTHROPIC_ORGANIZATION_ID"],
        service_account_id=os.environ["ANTHROPIC_SERVICE_ACCOUNT_ID"],
        workspace_id=os.environ.get("ANTHROPIC_WORKSPACE_ID"),
    ),
)
```